**Q: Where are the Zoom Video SDK Windows samples, and which project is which?**

The Zoom plugin's UI Integration Guide for the Zoom Video SDK on Windows places all of them in the `videosdk-windows-dotnet-desktop-framework-quickstart` folder, which it shows under `C:\tempsdk\`. There are four projects:

- `ZoomVideoSDK.Win32` is native Win32 with the Canvas API, where the SDK renders the video.
- `ZoomVideoSDK.Wrapper` is the shared C++/CLI bridge, the wrapper that the C# approaches require.
- `ZoomVideoSDK.WinForms` is C# WinForms with Raw Data, where your app renders the video.
- `ZoomVideoSDK.WPF` is C# WPF with `BitmapSource`, which adds a conversion step.

The Win32 project needs no wrapper because the SDK itself is native C++.